**Q: I'm fairly new to Claude Code subagents. I have a bunch of MCP tools connected, and I want one subagent to use only a couple of them. Is that possible, or does it always get everything?**

It's possible. When you create a subagent in Claude Code, the `tools` field in the subagent configuration file specifies which tools it can access, and that includes specific MCP tools.

The field gives you two options. If you omit `tools`, the subagent inherits all tools from the main thread. If you include it, write the individual tools as a comma-separated list, which gives you more granular control. In your case, add the `tools` field and list the MCP tools that this subagent should have.